**Design note: a rate limit status panel for a Python Agent SDK application**

The panel renders one `RateLimitInfo` object, the rate limit state that the Python Agent SDK delivers inside a `RateLimitEvent`. `status` is the only field without a default, so each other row needs an empty state.

**Headline.** This comes from `status`. The panel shows a neutral state for `"allowed"`, a caution state for `"allowed_warning"` (the limit is getting close) and a blocked state for `"rejected"` (the limit has been hit).

**Window label.** `rate_limit_type` names the window that applies. Its possible values are `"five_hour"`, `"seven_day"`, `"seven_day_opus"`, `"seven_day_sonnet"` and `"overage"`, and it can be `None`, in which case the label is hidden.

**Progress bar.** `utilization` is a fraction between 0.0 and 1.0, not a percentage, so the bar multiplies it by 100. A `None` value hides the bar instead of drawing it at zero.

**Reset time.** `resets_at` gives the moment the window resets, as a Unix timestamp.

**Overage row.** Pay-as-you-go overage usage has three optional fields of its own. `overage_status` reuses the same `RateLimitStatus` values as the headline, if applicable. `overage_resets_at` is the Unix timestamp for the overage window's reset and is kept apart from `resets_at`. `overage_disabled_reason` explains why overage is unavailable, if status is `"rejected"`, and the panel shows it when it isn't `None`.

**Details view.** An expandable area prints `raw`, the complete dict from the CLI, which includes fields that the dataclass leaves unmodeled.